An architect's laptop has become sluggish, and the office's IT helper suggests wiping the assistant's folders and starting fresh. She agrees, assuming that her months of chats about building codes will reappear once she signs in again.

They won't if her firm runs Claude Desktop on third-party (3P), the mode of Claude Desktop that keeps conversations, settings, and credentials on the device. In 3P mode, her conversation history exists only on that laptop, so deleting it is unrecoverable. The exceptions are SSH remote sessions, whose conversations the remote host also stores, and any export or copy that someone made.

The helper should therefore ask what she wants to keep before deleting anything. If the administrator has turned on `exportEnabled`, she can export her data, including sessions with their attached and output files, to a zip file first.